**Q: I coach people who use Levels. Once a client consents, I can go in through Claude and correct their food logs for them, right?**

No. The Levels connector gives Coaches read access only, and only for Clients who have consented. Consent lets you read a Client's data in Claude; it does not let you alter it. The Levels listing in the Claude marketplace states the limit without exceptions: "Coaches can never change a Client's data." So the connector's ability to edit or delete Logs, Levels' term for entries such as meals, does not extend to a Coach working with someone else's data. The connector's tool list includes `list_clients`.